A QA engineer compares two machines with the same network allowlist. On his test laptop, set up with nothing but a local configuration file, MCP Apps in Code sessions load from any site. On a colleague's centrally configured machine, they load from none.

Both run Claude Desktop on third-party (3P) 20.3155.0 or later, and every entry in `allowedEgressHosts` is an object. On a device whose only configuration is a local configuration file, such a list puts no limit on what MCP Apps in Code sessions load, and it doesn't turn on the sandbox in Code sessions. On other devices, those MCP Apps load from no website. To keep things closed on his laptop, he adds the entry `"none.invalid"`, which matches no website, and leaves `builtinBrowserAllowedDomains` empty:

```json
[
  { "host": "$packageManagers", "surfaces": ["claude", "code"] },
  "none.invalid"
]
```